Halfway through connecting the Office assistant to her university's cloud, a campus technology manager is called into a meeting and closes the session. The next morning she wonders whether she has to start over and find every ID again.

The `/claude-for-msft-365-install:setup` command, the wizard that configures the Claude Office add-in to call an organization's own cloud, keeps a setup log for this case. The log lives at `~/Desktop/claude-for-msft-365-install-setup.md`, with `~` resolved for the admin's platform. The command tells Claude to read the file before anything else if it exists, because the admin may be resuming a prior run and completed steps can be skipped. For each run, Claude starts a new section with this heading:

```
## Run — <timestamp>
```

Claude appends each command and its captured output, such as IDs and URLs, as the run proceeds.